**On-call runbook: a plugin upload alert**

Use this when an automated upload through the Claude Plugins API (Create a plugin or Create a version) has failed.

**1. Classify the failure.** A `5xx`, a lost response, or an error that might follow your own retry leaves the outcome unknown. Retries include those that the SDK and the `ant` CLI make by default: one call can send the upload up to three times, and the code sees only the last response. Establish what the first attempt stored before moving on.

**2. Run the check for the endpoint.** For Create a version, list the plugin's versions and look for a newer one that your key uploaded. For Create a plugin, send the create again. Success or `409 plugin_name_taken` feeds the check. Any other response is handled by its status, like any failed upload. For example, a `413` needs its cause fixed, and a `429` needs a wait for the time in `retry-after`.

**3. Pace further uploads.** Wait with backoff between them.

**4. Stored, but members cannot use the skills?** Follow the procedure for `registration_pending`, the error that means the files were stored but the new version's skills were not fully registered with claude.ai. Other failures can leave registration incomplete too, and no field shows it. Rule out the version's content scan and the plugin's installation settings first. Then:

* *Not pinned:* upload the same files again as a version. This stores one more identical version, normally served at once, and members can lose the plugin to its content scan.
* *Pinned (`served_version_id` was set):* upload a new version and set `served_version_id` to it.

**5. Escalate.** At the team's own retry limit, stop uploading and contact support with the `request_id`.